**`client_asserted` and `synthetic_marker`** are two `provenance` types in Claude Compliance API local session transcripts. `client_asserted` marks assistant content that the client supplied as conversation history; `content` shows what the model received, but its authorship is not verified. It never appears on user-role messages. `synthetic_marker` marks a transcript marker that the endpoint generated, rather than content either party sent during the session. Both types can result from normal request or client processing, not only from client modification.